**How to keep a Messages API request off your Priority Tier capacity (Python)**

This procedure is for organizations that already hold a Priority Tier commitment on the Claude API. Priority Tier is the service tier whose requests are prioritized over all others, and a commitment is the contracted capacity that gives access to it. Service tiers are legacy and Anthropic has stopped selling commitments, so without one the Messages API has no Priority Tier capacity to draw on.

1. **Check the model.** Service tiers work with select models only. On the Messages API these are Claude Fable 5, Claude Opus 4.8, Claude Opus 4.7, Claude Opus 4.6, Claude Opus 4.5, Claude Sonnet 4.6, and Claude Haiku 4.5.

2. **Know the default.** With a commitment in place, requests use Priority Tier without any extra setting. The `service_tier` parameter defaults to `"auto"`, which takes Priority Tier capacity when it is available.

3. **Opt out per request.** Pass `"standard_only"` for work that should run on standard capacity alone, as in this call with the Anthropic Python SDK:

```python
import anthropic

client = anthropic.Anthropic()

message = client.messages.create(
    model="claude-opus-4-8",
    max_tokens=1024,
    messages=[{"role": "user", "content": "Hello, Claude!"}],
    service_tier="standard_only",
)
print(message.usage.service_tier)
```

4. **Read the result.** The `service_tier` field in the response's `usage` object reports which tier the request was assigned. A request that ran on Priority Tier shows `"priority"` there.

The parameter belongs to the Messages API. Managed Agents has no service tier support, so this opt-out has no counterpart there.